Before writing any conversion logic, a developer on a crossword-archive site asks whether it is needed at all. Every puzzle page is a 1075×1520 scan, and Claude will return a box for each grid and clue list.

The answer depends on the model's resolution tier in the Claude API, which sets how large an image can be before Claude resizes it. Such a scan costs `⌈1075 / 28⌉ × ⌈1520 / 28⌉` = 39 × 55 = 2,145 visual tokens.

A high-resolution-tier model has a budget of 4,784 tokens and an edge limit of 2,576 px, so it leaves the scan unresized, and returned coordinates map directly onto the original. A standard-tier model allows 1,568 tokens and shrinks the same scan to 924×1307, which calls for pre-resizing or rescaling. The developer confirms the model's tier and repeats the calculation if scan dimensions change.